Structured outputs, the Claude Platform feature that makes Claude's responses follow a schema, fit several kinds of work. They suit extracting data from text or images, sorting content into categories, generating structured reports, and formatting API responses. They are also the right choice when careful prompting has not been enough and Claude still returns invalid JSON, missing fields, inconsistent types, or other schema violations.